**`maxRetries` on the Anthropic Java SDK client builder**

`maxRetries` is a client builder method in the Anthropic Java SDK that sets a custom number of retries for Claude API requests. It replaces the default of two. The client below is configured with four retries:

```java
import com.anthropic.client.AnthropicClient;
import com.anthropic.client.okhttp.AnthropicOkHttpClient;

AnthropicClient client = AnthropicOkHttpClient.builder()
    .fromEnv()
    .maxRetries(4)
    .build();
```

The call sits in the `AnthropicOkHttpClient.builder()` chain, ahead of `build()`.